# Troubleshooting Claude Tag: settings that don't behave as expected

These entries cover Claude Tag (Claude in Slack), its fast mode (quicker output at a higher per-token cost), and environments (organization-shared cloud environments that add tools, variables or web access to a channel's sessions).

**The Fast mode toggle can't be changed.** The toggle sits under **Capabilities** at **Organization settings > Claude Code**, and turning it on is an Owner's job. It is locked for organizations whose billing runs through AWS Marketplace.

**The toggle is on, and you want to check that setup is complete.** Fast mode draws from usage credits, so confirm that those are also turned on at **Organization settings > Usage**.

**A thread that was on Sonnet now shows Opus, even after `!fast off`.** This is expected. Sending `!fast` in a thread on any non-Opus model switches the thread to the newest Opus model your organization allows, and turning fast mode off leaves it there. Asking Claude in the thread to switch models changes that thread's model.

**A channel manager can't change the channel's environment.** Channel managers, available on the Enterprise plan, set a channel's default model, repositories, connections and plugins, but not its environment. An Owner must both create the environment and choose it on a scope, meaning a channel, a workspace, or the **Slack** page that covers the whole organization.

**Claude can't find a tool after the environment was changed.** Check whether the thread began before the change. A running thread holds on to the environment it started with. Open a fresh thread and ask Claude to run the tool that the environment's setup script installed.